**I've got a pile of old layouts from other tools. If I bring them into CoDesign, I assume they get flattened and I lose the ability to change anything. Is that how it goes?**

Not according to the plugin's listing in the Claude marketplace. The CoDesign listing invites users to "Bring in what you have" and names four file types that can come in: InDesign, Photoshop, PowerPoint and PDF. It states that those files stay editable. So a PowerPoint deck or an InDesign layout brought into CoDesign is, by the listing's claim, still a design that can be changed afterward.